Beatriz, an embedded-systems engineer, signed in with `claude auth login` a long while ago and then got pulled onto another project before she ever opened a session. When she finally runs `claude`, first-launch setup asks her to log in, although she remembers having done so.

Claude Code can skip the first-launch login prompt after an earlier sign-in, but an expired sign-in is one of the exceptions. If the earlier sign-in has expired and Claude Code can't refresh it, setup shows the login prompt instead of skipping it. The fix is to log in again at that prompt.

Expiry is one of several possible causes. The prompt can also come from an administrator's `forceLoginOrgUUID` restriction, from a `forceLoginMethod` setting that requires another kind of login, or from a version before v2.1.290.